**DestVI**

DestVI is the deconvolution method in scvi-tools, and it is based on variational inference. Given spatial transcriptomics data and a single-cell reference, it estimates the proportion of each cell type at every spot. The scvi-tools skill in Anthropic's bio-research plugin presents it for data from technologies like Visium, which capture gene expression at defined spatial locations. Many such platforms have multi-cellular resolution, so one spot can hold more than one cell.